Trust in a recalled plan has to be earned by comparison with something the platform emitted. In Claude Managed Agents (beta), an agent that prints its dynamic workflow is rewriting it out of its conversation context, with no archived original being returned. Phase names give the point of comparison. If the session ran several workflow runs, use the run in question, and allow for truncation, because emitted names stop at 64 characters. The reference for the check is that run's `workflow_run.created` event.